**I raised the budget on my Claude Managed Agents session, but the workflow runs haven't resumed. What am I missing?**

Raising or removing the budget normally resumes the workflow runs (executions of agent-written programs, part of the dynamic workflows beta) that the budget paused. There are two exceptions:

- **An interrupt also paused them.** The budget change doesn't resume those runs. Send a `user.message` asking the agent to continue its runs.
- **The session's usage includes a model with no list price.** Raising the budget isn't enough, and only removing it resumes the runs.

A run may also have ended. Its lifetime keeps passing during a pause, so it can end with `timeout_error` while paused. Check the unit too: the budget amount is in cents, so "500" is $5.